**How to assemble a morning summary under the inbox-manager triage rules**

The triage rules for the inbox-manager skill, in Anthropic's Small Business plugin, end with a sample morning summary for a made-up business. These steps follow its layout and apply several of the rules.

1. **Set aside threads that a colleague already answered.** When someone else at the business has replied, the skill tells Claude to leave the thread alone and note it. Adding a reply underneath looks disorganized, and it undercuts the person who handled the matter.
2. **Fill the "Needs you" section.** This section is for items that the owner personally has to act on. Among them are decisions only the owner can make, such as approving a change order or accepting or declining a job. Money moving also qualifies, for instance an invoice over the owner's threshold, a refund request or a payment dispute. So does an unhappy customer, seen in a complaint, an escalation or a second email with a sharper tone.
3. **Summarize "Drafted and waiting."** The sample lists eleven replies awaiting approval: three scheduling replies, two supplier confirmations, four routine service questions and two referral thank-yous.
4. **Count what was "Handled."** The sample reports 48 items as 26 receipts, 11 newsletters, 7 shipping notices and 4 platform notifications.
5. **Record what was "Handed off."** In the sample, this last section shows two vendor bills passed to `ap-processor` and one web form inquiry passed to `speed-to-lead`.